**Claude for Google Workspace: an overview**

Claude for Google Workspace is an extension that places a Claude sidebar inside Google Docs, Google Sheets, and Google Slides. Claude reads whichever file is open and edits that file directly. A person can therefore draft, analyze, restructure, and restyle work without carrying text out to a chat window and pasting the result back.

The extension is in beta for the Pro, Max, Ultra, Team, and Enterprise plans. A Claude plan is only one of two requirements: the person also needs a Google account that is allowed to install apps from the Google Workspace Marketplace, the store where the extension is listed.

The work Claude takes on depends on the app:

- **In Docs**, it drafts, rewrites, shortens, and restructures long documents. A typical request is "This brief is 14 pages. Cut it to 6 without losing any of the numbered requirements."
- **In Sheets**, it builds spreadsheet models, explains, writes, and fixes formulas, cleans up data, and adds charts. One example is "Column D has dates in three different formats. Normalize them to YYYY-MM-DD."
- **In Slides**, it creates new slides and splits, tightens, or restyles existing ones, as in "Make the titles across the deck parallel and under eight words each."

A similarly named feature is easy to confuse with the extension. The Google Workspace connectors in Claude are used while chatting at claude.ai, where they let Claude search and reference Drive, Gmail, and Calendar. The extension reverses the direction: the person stays in a document, spreadsheet, or deck, and Claude comes to that file.